**My lead keeps sending my reviewer vague tasks. What should I write about a specialist so a Claude Managed Agents coordinator knows how to use it?**

Work on the specialist's `description`. In Claude Managed Agents (beta), the coordinator picks whom to spawn from each roster entry's name and description, so that text should cover three things: what the agent does, which inputs to hand it, and what it reports back. For a concurrency reviewer created with the Python SDK's `client.beta.agents.create`:

```python
description="Read-only reviewer for race conditions, deadlocks, lost updates, and retry/idempotency bugs. Give it the changed file paths and the invariants that must hold; it reports findings with file:line evidence. Spawn several on the same change for independent reviews.",
```

The middle sentence names the inputs and the output format. The last one tells the coordinator that this single rostered agent can be spawned several times on one change for independent passes.